**Every cache-priming call gives me one junk token that I throw away. Is there a cleaner way?**

That token comes from priming with `max_tokens: 1`. Change it to `max_tokens: 0` wherever the request allows it. The Claude API then writes the prompt cache at your `cache_control` breakpoint and returns an empty `content` array. You have no single-token reply to discard, no output tokens are billed, and the purpose of the request is unambiguous.

"Where the request allows it" matters. A zero-token request is rejected when it sets `stream: true`, `thinking.type: "enabled"`, `output_config.format`, or a `tool_choice` of `{"type": "tool", ...}` or `{"type": "any"}`, and also inside Message Batches. A cache write is still charged if the prefix isn't already cached.